**Q: Does `claude -p` pick up my project's CLAUDE.md on its own, or does it start blank? Same question for the SDKs.**

It doesn't start blank. When you run Claude Code non-interactively with `claude -p`, the default behavior at startup is to look for local `CLAUDE.md` files, settings and MCPs (the MCP servers that connect Claude to tools such as Slack or Sentry). The Claude Code TypeScript SDK and Python SDK perform the same search by default. That default is expected to change: the Claude Code team plans to make `--bare` the default in a future version. For now, `--bare` is an opt-in flag that gives roughly 10× faster startup.